A site coordinator is unsure whether a mild injection-site reaction, probably unimportant, needs paperwork, and what details to write down. The customizable example text in section 8.3.4 of the clinical trial protocol template, from the clinical-trial-protocol skill in Anthropic's anthropics/healthcare repository, covers it. All adverse events (AEs) not meeting the criteria for serious adverse events (SAEs), including local and systemic reactions, are captured on the appropriate case report form (CRF).

The information collected is the event description, time of onset, the clinician's assessment of severity, relationship to study product, and time of resolution or stabilization. Relationship is assessed only by those with the training and authority to make a diagnosis. All AEs occurring while on study must be documented regardless of relationship and are followed to adequate resolution. In a protocol that adopts this wording, the reaction goes on the CRF.